`src/index.ts` is the Worker in the Cloudflare Containers demo of anthropics/claude-quickstarts. It accepts only POST requests, caps the request body at 1 MiB, and checks the webhook signature. After those checks, it polls the self-hosted environment's queue and acknowledges (acks) work until the queue is empty, handling 25 items at most. Any work item whose environment or ID shape is wrong is skipped.